When should you review firewall rules for a Claude Enterprise MCP tunnel client that won't connect? Do it when the DNS check or the TCP check fails, and compare the rules against the outbound connections that the stack makes. These checks come from the tunnel client's `doctor` command. If that command prints an error message, or the tunnel client has logged one, the list of tunnel client errors is where to find it.